**Q: No more errors after switching from Claude Mythos 5 to Claude Mythos 5.2. Are we done, or is there cleanup left?**

Three follow-ups remain. Re-run your effort sweep, meaning your comparison of effort levels, against `claude-mythos-5-2`; effort is the parameter that controls how deeply the model thinks. Then take fresh baselines for cost and latency. Prices changed: Claude Mythos 5.2 costs $8 USD per million input tokens and $40 USD per million output tokens, down from $10 USD and $50 USD on Claude Mythos 5.

Finally, review what you carried over. System prompts, skills and other instructions written for earlier models should be checked against Anthropic's guidance on reviewing prompts and harnesses designed for earlier models.